Greta owns a cleaning company with hourly staff and a few freelancers. She wants to see what she paid her people last month next to what her books say she paid.

The month-end-prep skill in Anthropic's small-business plugin adds a Payroll sheet to its close packet workbook for this comparison, but only when a payroll connector is connected. The sheet sets payroll totals beside what the ledger recorded, with one row per payroll run, a contractor row and a total row. The Run column shows the check date, or "Contractors" for the contractor-payments row. Four columns draw on the connector's fields:

| Column | Field |
|---|---|
| Gross pay | `totals.gross_pay` |
| Employer taxes | `totals.employer_taxes` |
| Employee taxes | `totals.employee_taxes` |
| Net pay | `totals.net_pay` |

The contractor row is the exception: its Net pay figure uses `total.wages`, spelled with the singular `total`.